Nothing has to be switched on for Claude Sonnet 5 to determine its own amount of thinking, since that behavior is active from the start. It is called adaptive thinking. A developer who wants to guide how deep that thinking goes for a particular workload, such as code review versus short summaries, chooses an `effort` level for it. Left untouched, the parameter sits at `high` in both Claude Code and the Claude API.